An operations lead at a regional bookshop chain is asked whether an AI connection to the company's email marketing tool is broad enough to be worth trying. He wants to know how many actions it offers and which parts of the work they touch.

The MailerLite listing in the Claude marketplace answers with a list of 24 tools. They fall into three areas: subscribers (including imports), campaigns and groups.

- **Subscribers:** nine tools, from `add_subscriber` to `forget_subscriber`, counting the import tool `get_single_import`.
- **Campaigns:** eight tools, such as `create_campaign` and `schedule_campaign`.
- **Groups:** seven tools, such as `list_groups` and `assign_subscriber_to_group`.

Nine, eight and seven add up to the 24 that the MailerLite plugin names. He can compare the team's weekly chores against those three areas and see which ones have a matching tool.